**Curious about internals: is the "tokens left" countdown that Claude sees part of what prompt caching reuses between requests?**

The countdown marker doesn't match from one request to the next. With task budgets, a Messages API beta on supported models such as Claude Opus 5.6 (header `task-budgets-2026-03-13`), the server injects the marker on each request. It shows how many tokens remain in the current agentic loop, and your client neither writes nor sends it.

What you control is the `task_budget` value itself. Decrementing `task_budget.remaining` on each follow-up invalidates any cache prefix containing it, so to preserve caching, set the budget once on the first request and rely on the server-side countdown.